After a neighboring factory had its files locked for ransom, a plant's IT manager wants to know how often such attacks get stopped before anything is scrambled. Anthropic's customer case study on eSentire supplies two numbers to compare. Industry-wide, only 44% of ransomware attacks are stopped before encryption. eSentire, a managed detection and response provider whose Atlas platform uses Claude to run autonomous threat investigations, achieved 99.96% ransomware containment before any file encryption. That is more than double the industry average. The measure concerns timing: it counts attacks contained before any file was encrypted, which is the outcome the IT manager is asking about.